Thinking blocks in the new look of the Claude Code VS Code extension respond differently to a click from version 2.1.336. A click on one block opens only that block. The keyboard shortcut Ctrl+O acts on every thinking block together, opening or closing all of them. The changelog describes this for the new look, the extension's newer interface.